To get the most thorough work out of a bridge-inspection report analyzer, an engineer raises Claude Opus 5.6 (`claude-opus-5-6`) to the `max` effort level. Its sessions are long, older context is already summarized automatically, and the output limit sits at 16,000 tokens without streaming.

Those settings need two changes. The analyzer uses threshold compaction, the beta Messages API feature enabled by the `compact_20260112` edit and the `compact-2026-01-12` header. On Claude Opus 5.6, a `max_tokens` of 16,000 is the general minimum for compaction, but at the `xhigh` or `max` effort level the guidance is different:

- Set `max_tokens` to at least 64,000.
- Stream the response.

The limit matters because `max_tokens` also caps the summary. If it is too low, the summary can be cut off or missing, and the API reports no error.